**After I swapped `"default"` for an explicit model list, async tools and oversized images started to matter. Why the stricter behavior?**

Server-side fallback (beta on the Claude API) filters for you under default routing and holds you to your choices with a list.

When `fallbacks` is `"default"`, which needs `server-side-fallback-2026-07-01`, a model without async tools support is skipped. A model that would resize an image sent with `"oversized_image": "error"` is dropped.

A list gets no such filtering. If the request uses async tools, every model that you name must support them. Images marked `"oversized_image": "error"` are checked up front against each listed model. When that check fails, the target size in the error is one that fits all of the listed models.